**Values of `organization_type`**

In the Claude Compliance API's List organizations response, `organization_type` takes these values:

| Value | Kind of organization |
| --- | --- |
| `claude_enterprise` | claude.ai, Enterprise plan |
| `claude_team` | claude.ai, Team plan |
| `claude_platform` | Claude Console |
| `null` | Any other kind, such as claude.ai on another plan |

The set is open. Anthropic can add values, so a client should handle a value it does not recognize the same way it handles `null`.